Mei manages e-commerce for a shoe company that advertises its product range in two ways on TikTok. Some ads promote the catalog for the company's website and app, and other campaigns run for its shop on the platform. Her last review mixed the two together and confused her team.

The skill that fits is `tiktok-ads-catalog-commerce`, part of the TikTok Ads Optimizer - Automations.app plugin in the Claude marketplace. Its listing states that it audits TikTok web/app Catalog Ads and eligible TikTok Shop campaigns without conflating workflows.

Two details matter for Mei. The skill keeps the Catalog Ads workflow and the TikTok Shop workflow distinct, and its TikTok Shop coverage applies to eligible campaigns. It belongs to the plugin's set of 11 read-only agent skills, which Mei gets by selecting "Add to Claude" on the marketplace page.